**One spend limit, known ID. How do I fetch it or remove it in the Claude API?**

Append the ID to the spend limits path. In the Claude API's beta Spend Limits endpoints, a `GET` request to `/v1/organizations/spend_limits/{spend_limit_id}` retrieves the spend limit with that ID, and a `DELETE` request to the identical path deletes it.

```
GET    /v1/organizations/spend_limits/{spend_limit_id}
DELETE /v1/organizations/spend_limits/{spend_limit_id}
```

Replace `{spend_limit_id}` with the ID of the limit in question. The two operations are called Get Spend Limit and Delete Spend Limit.